**Upload a JPEG, then ask Claude about it (Python)**

*Could someone show the whole flow for uploading a local image and referring to it in a message?*

Two calls do it in the Anthropic Python SDK. Open the file in `"rb"` mode and send it to the Files API through `client.files.upload`. The result's `id` then becomes the `file_id` in an `image` block with source type `file`. This assumes `vision-example.jpg` is in your working directory:

```python
import anthropic

client = anthropic.Anthropic()

with open("vision-example.jpg", "rb") as f:
    file_upload = client.files.upload(file=("vision-example.jpg", f, "image/jpeg"))

message = client.messages.create(
    model="claude-opus-5-6",
    max_tokens=1024,
    messages=[
        {
            "role": "user",
            "content": [
                {
                    "type": "image",
                    "source": {"type": "file", "file_id": file_upload.id},
                },
                {"type": "text", "text": "Describe this image."},
            ],
        }
    ],
)
print(message.content)
```

Amazon Bedrock and Claude Models on Google Cloud (Google managed) don't offer this source type; they need base64.